**Q: If I leave a setting blank in the Enterprise Admin Console, does Claude Desktop use my MDM profile's value? And does it use the profile's provider when Anthropic is unreachable?**

No to both. Take a device on the console's configuration whose managed profile sets keys beyond app-behavior keys. The console supplies the inference provider, restrictions, telemetry, and the update, relaunch window, and re-check keys. The profile's values, and those of its bootstrap server, don't apply even where the console leaves a setting unset, so set every setting you rely on in the console.

When the app can't reach `api.anthropic.com`, it doesn't fall back to the profile's provider or server. A few keys still come from the profile, such as the network proxy keys and `disableWslSessions`.